# Decision guide: tool call, skill or subagent?

Anthropic's StockPilot workshop (Code with Claude 2026, in the anthropics/cwc-workshops repository) starts from a fictional inventory agent at an outdoor-gear retailer. Over six months in production it accumulated 12 tools, 3 hardcoded subagents and a 402-line system prompt. Each addition made sense at the time, the workshop says, and the trouble lies in the total. To sort out such an agent, the workshop offers a framework and three quick checks.

## The three options, cheapest first

The framework arranges the options on a scale that runs from cheaper and weaker to more powerful and more costly.

1. **Tool call.** One function, stateless and deterministic. It sits at the cheap end.
2. **Skill.** Instructions that the agent reads on demand. It sits in the middle.
3. **Subagent.** A separate agent that has its own context window and its own goal. It brings the most power and the most cost.

## The smell tests

**Does the tool return more than 2k tokens?** Use code execution instead of the tool.

**Are you writing "always do X before Y" in the prompt?** That text should become a skill.

**Is the subagent's output one number?** Then it shouldn't be a subagent.

## Applying them to StockPilot

The three tests line up with the three things that grew in the inherited agent. The token test can be put to each of the 12 tools, the "always do X before Y" test to the lines of the 402-line prompt, and the one-number test to each of the 3 hardcoded subagents.